Nothing is kept after the response when Anthropic's servers search a request's tool definitions for Claude, since each call performs the search in memory. This describes the data handling of the Claude API tool search tool on `/v1/messages`. Its two eligibility statuses differ: HIPAA is listed as not eligible, while zero data retention is listed as eligible, subject to restrictions for Covered Models.